**A colleague put a bigger Claude model on our latency shortlist. Isn't that backwards when we want shorter waits?**

Your colleague has it right. Model, effort and thinking form one search space for latency tuning on the Claude API. A larger model at lower effort can beat a smaller model at higher effort on both axes, and the reverse can happen too, so size alone doesn't predict the winner on your workload.

That's why the sweep covers models above your current one as well as below it, each crossed with its effort levels and thinking settings. While this sweep runs, leave every other lever at its baseline setting, the value in your current setup.